Four things come out of a request written for Claude Opus 4.6 or an older Opus model before it goes to Claude Fable 5.2. Three are the parameters `temperature`, `top_p`, and `top_k`. The fourth is `thinking: {type: "enabled", budget_tokens: N}`, the fixed thinking budget. Only that last one has a named successor: effort, the parameter that controls how deeply Claude Fable 5.2 thinks, for which you pick a level.